**Worked example: batching DeFi position queries in TRES Finance**

The `tres-asset-balance-validation` skill in the TRES Finance plugin for Claude Code counts the underlying tokens of DeFi positions when it compares per-asset token amounts with DeBank, and unmatched positions are among the things it flags. Suppose one Ethereum wallet has positions in two protocols. The skill would gather the TRES side like this.

**Discover the protocols.** It begins by fetching DeBank's `all_complex_protocol_list` for the wallet, which shows the protocols where positions exist.

**Translate the names.** Each DeBank protocol name is mapped to a TRES application name. TRES application names are lowercase and hyphenated, and in this example they are "aave-v3" and "verse".

**Batch with aliases.** GraphQL aliases, here `a1:` and `a2:`, let a single query carry several wallet+platform+application combinations of `getStatelessWalletsPositions`:

```graphql
query {
  a1: getStatelessWalletsPositions(walletIdentifiers: ["0x..."], platform: ETHEREUM, application: "aave-v3") {
    walletIdentifier displayName positionType platform id
    children { symbol amount assetIdentifier fiatValue }
  }
  a2: getStatelessWalletsPositions(walletIdentifiers: ["0x..."], platform: ETHEREUM, application: "verse") {
    walletIdentifier displayName positionType platform id
    children { symbol amount assetIdentifier fiatValue }
  }
}
```

Both aliases supply the two required parameters. `walletIdentifiers` takes an array of addresses, and `platform` takes an enum value, which would be `POLYGON` or `ARBITRUM` for those chains. A position-level `fiatValue` field is also available in the results, alongside the fields shown.

**Respect the size limit.** To avoid timeouts, the skill keeps each batched query to about 6 aliases at most.